**What does a command file in a Claude Code plugin look like? I assume it's just markdown rather than a script.**

That assumption matches the minimal plugin example in the plugin-structure skill of Anthropic's plugin-dev plugin. There, a command is a markdown file placed in the plugin's `commands/` directory. It opens with frontmatter, a block of fields between two `---` lines, which gives the command a `name` and a `description`. A markdown body of instructions follows. The sample `commands/hello.md` begins like this:

```markdown
---
name: hello
description: Prints a friendly greeting message
---

# Hello Command

Print a friendly greeting to the user.
```

Below that, an Implementation heading in the same file spells out the message to output.